**Q: As the admin, I pin our Bedrock models centrally. Will Claude Code nag my users at startup to update those pins?**

That depends on where the pin lives and what it points to. Claude Code's startup model checks on Amazon Bedrock can prompt a user to update a pin on an older version, but they neither check nor prompt for these:

* A pin in the `env` block of managed settings.
* A pin whose value is an application inference profile ARN, since the administrator manages it.
* On Claude Code v2.1.354 or later, a pin in the `env` block of project settings, of local settings, or of settings passed with `--settings`.

If your central pin is in the `env` block of managed settings, your users aren't prompted about it.